**Calling Claude inside a Java lambda: will I be fighting `throws` clauses?**

*Other libraries make me wrap every stream step in try/catch, and I'm bracing for the same with the Anthropic Java SDK.*

You won't, because this SDK doesn't use checked exceptions, the kind Java forces you to catch or declare. Lambdas are one of its four reasons. In the SDK's view, checked exceptions:

- are verbose to handle
- encourage error handling at the wrong level of abstraction, where nothing can be done about the error
- are tedious to propagate
- don't work well with lambdas

The last two come from the function coloring problem. Checked exceptions are widely considered a mistake in Java, which is why Kotlin omitted them.